**"Started, not finished" in a Ruby or TypeScript tool result**

Four minutes is a long time to hold back every tool result of a turn. With async tools on the Claude Messages API, a Ruby or TypeScript application replies to the slow call immediately, declares the wait tool in `tools`, and sends the outcome in a later `tool_result`. The early reply carries one extra key with an ordinary string value, and it cannot also carry `is_error`. In Ruby:

```ruby
{type: "tool_result", tool_use_id: call.id, content: "The build has started.", status: "running"}
```

TypeScript adds the identical key, `status: "running"`, to an `Anthropic.ToolResultBlockParam`.